The board of a food-bank network wants a monthly figure before approving a tool that summarizes donor reports. Its volunteer developer expects 10 million input tokens and 2 million output tokens a month and has prototyped on Claude Sonnet 5.5.

Base prices per million tokens give the comparison:

| Model | Input / output | Monthly cost |
| --- | --- | --- |
| Claude Fable 5.2 | $8 / $40 | $160 |
| Claude Opus 5.6 | $4 / $20 | $80 |
| Claude Sonnet 5.6 | $2 / $10 | $40 |
| Claude Sonnet 5.5 | $2 / $10 | $40 |
| Claude Haiku 5.5 | from $0.10 / $0.50 | from $2 |

Claude Sonnet 5.5 is a legacy model priced the same as the current Claude Sonnet 5.6, at half of Claude Opus 5.6 and a quarter of Claude Fable 5.2. The Claude Haiku 5.5 numbers are starting prices.